**Remote sessions in the Compliance API**

A remote session, as Anthropic's Compliance API uses the term, is a Cowork session that runs in an Anthropic-managed cloud environment. The API reference documents these sessions under the path `/v1/compliance/apps/sessions/remote`. One endpoint there lists remote sessions across the organizations that the key may read, and a second retrieves the transcript of a single remote session, which is identified in the path by its `claude_remote_session_id`.